**How to clear "no simulators were found" in Claude Code Desktop**

The iOS Simulator pane in Claude Code Desktop displays your app in Apple's iOS Simulator while Claude builds, runs, or checks it. The pane is in public beta on macOS. It relies on Apple's simulator tooling, which comes from Xcode rather than from the desktop app.

**What the message tells you**

A report that no simulators were found means Xcode is present on the Mac but has no iOS simulators to list. You don't have to guess at the remedy, because the pane displays the setup steps and checks off each one as it completes.

**Installing the missing piece yourself**

The missing piece is the iOS simulator runtime, and either of two methods installs it:

- Open Xcode's settings and download the iOS simulator runtime.
- Run this command in Terminal:

```bash
xcodebuild -downloadPlatform iOS
```

**If the pane never opens at all**

That is a separate symptom, but it calls for a related check. Confirm that Xcode is installed, that the iOS simulators are installed, and that your Xcode is one of the recommended versions. Xcode 26.x and Xcode 27 are both recommended, and the pane works with either.

On a Mac with more than one Xcode, the pane follows the `xcode-select` setting. To point it at an install located at `/Applications/Xcode-26.4.app`, for example, run:

```bash
sudo xcode-select -s /Applications/Xcode-26.4.app
```

Quit and reopen Claude Desktop afterward so that the pane picks up the new selection.